**`access_type` `passthrough` and conversation continuity**

`passthrough` is the `access_type` set on a user profile for a company that buys API access from you. Its `uprof_` ID should appear on every Claude API request of a conversation. Adding it midway, removing it, or replacing it with another ID can make the API drop earlier thinking blocks, as it does with blocks from another account, and the reply is then written without that reasoning. With the Python SDK, reuse one value on each turn:

```python
message = client.messages.create(
    model="claude-opus-5-6",
    max_tokens=1024,
    messages=[{"role": "user", "content": "Hello, Claude"}],
    user_profile_id=profile_id,
)
```